**Glossary: terms behind OpenTelemetry tracing of Claude API calls in Java**

**Span.** A record of one unit of work in a trace. When a Java application calls the Anthropic Java SDK from inside a span of its own, three spans nest: the application's span is outermost, the SDK span lies within it, and the Claude API span lies within the SDK span.

**Exporter.** The component that sends spans somewhere. `LoggingSpanExporter` prints each one to the console.

**Span processor.** The link between the tracer provider and the exporter. For console output, a `SimpleSpanProcessor` wraps the `LoggingSpanExporter`.

**Tracer provider.** The object that holds the span processor, built as an `SdkTracerProvider`:

```java
var tracerProvider = SdkTracerProvider.builder()
    .addSpanProcessor(SimpleSpanProcessor.create(LoggingSpanExporter.create()))
    .build();
```

**Propagator.** The component that carries trace context in request headers. OpenTelemetry for Java registers none when it is built in code, so a global setup names one explicitly, next to the tracer provider:

```java
OpenTelemetrySdk.builder()
    .setTracerProvider(tracerProvider)
    .setPropagators(ContextPropagators.create(W3CTraceContextPropagator.getInstance()))
    .buildAndRegisterGlobal();
```

**`OpenTelemetryOptions`.** The Anthropic Java SDK's client-wide tracing settings, such as the tracer provider and the content mode. They are handed to the client builder.

**`OpenTelemetryRequestOptions`.** The settings for a single call, holding that call's conversation ID. They travel inside `RequestOptions`.

**`openTelemetry(...)`.** A method name found on two builders. On the client builder it accepts the client-wide options, and on the `RequestOptions` builder it accepts the per-call options, so the builder that the method is called on tells you which level is being configured.